**An interface that waits for the agent's words**

Some front ends assume that any text from the agent will reach them as one particular stream event, and they wait for it before updating. That assumption has to go when a Claude Managed Agents (beta) session uses async tools, the setting that lets an agent make tool calls from scripts and continue meanwhile. The event is `agent.message`, and a client that expects it for the whole of the agent's text needs to be changed.